**Stitching a test-data file together from pieces**

A QA engineer at a furniture retailer has Claude Sonnet 5 write a huge set of synthetic product reviews for load testing. The file needs about 200K tokens, so her script makes two calls and glues the halves together, which leaves duplicates at the seam.

The split exists because Claude Sonnet 5 outputs at most 128K tokens on the synchronous Messages API. A higher ceiling is available on the Message Batches API: as a beta, Claude Sonnet 5 can produce up to 300K output tokens there when the request carries this beta header:

```
output-300k-2026-03-24
```

Her 200K-token file fits in one batch request to `claude-sonnet-5` with that header. The 300K figure applies to the Message Batches API only; synchronous Messages API calls stay limited to 128K tokens.